The bucket of an External Storage can fail Anthropic's check and later pass it again, and the Claude API's webhooks (beta) have an event type for each outcome. In both payloads, `data` names the External Storage by its `estrg_...` ID in `external_storage_id` and also contains `organization_id` and `id`. Handlers should use `external_storage_id`, because `id` inside `data` is deprecated. A failed check is typed `external_storage.failed`, while a bucket that passes once more is typed `external_storage.recovered`.